**Federation settings seem ignored since I set a token variable**

*Yesterday I put an access token in `ANTHROPIC_AUTH_TOKEN` to try a cURL request against the Claude API, and I added it to our service's environment too. Could that interfere with Workload Identity Federation?*

Yes. `ANTHROPIC_AUTH_TOKEN` takes precedence over your Workload Identity Federation settings, so where the variable is set, it wins over the federation setup that would otherwise apply. Remove it from the service's environment.

When the variable holds an access token for a cURL request, such as one that creates a Claude Managed Agents (beta) session, set it only in the shell where that request runs. Your cURL call can read the token there, and the federation settings used elsewhere aren't overridden.